**If I cut the agent token lifetime on self-hosted Claude Managed Agents, do tokens already out there expire sooner? And how short can I go?**

Tokens that were already sent are unaffected. Each one stays valid until its own `exp` claim.

The setting is `agent_identity.token_lifetime` (`CMA_AGENT_IDENTITY__TOKEN_LIFETIME`), which measures the time from a token's `iat` claim to its `exp` claim and defaults to `5m`. The lower bound isn't a fixed number. It is the value of `limits.mcp_call_timeout` plus `1m`, so check that timeout before you choose. If the timeout were `2m`, for example, the shortest allowed lifetime would be `3m`. The upper bound is fixed at `15m`.